On-demand compaction covers four models from the Claude 4.x generation: `claude-opus-4-6`, `claude-opus-4-7`, `claude-opus-4-8` and `claude-sonnet-4-6`. The feature, in beta on Claude Platform with the header `compact-2026-09-04`, lets an application send one request with the `compaction` parameter and receive a conversation summary in place of a reply. Three of the four are Opus models, and Sonnet 4.6 is the only 4.x Sonnet on the list.